Farid's data team has stored agent test results in its own format for a long time, and several reports depend on it. He is reluctant to adopt a comparison tool if it means abandoning that format.

He does not have to. Under the Baseline step of Anthropic's single-agent-loop-kit, a team that already has a results format it likes keeps it and writes a small adapter that emits the kit's result rows, one JSON row per task and rep. The kit's `compare.py` script reads those rows.

To see which fields the adapter should produce, Farid can run the script's help, with the skill's folder filled in:

```
python3 <skill folder>/scripts/compare.py --help
```

That command lists the fields `compare.py` reads. His existing reports stay as they are, and the adapter supplies the rows for the comparison.